Nadia, an admin at a research lab, attached a bundle with the lab's repository to a channel, yet Claude in that channel still doesn't use it. She wants to know which settings govern a single channel before she digs any further.

In Claude Tag, every Slack workspace and every channel is controlled by two things on its page: an enable switch, and a **Claude Tag version** setting. Bundles apply only where the New version answers, so a bundle has no effect in a channel that is still on Legacy, the earlier Claude in Slack. Nadia opens the channel under **Claude's access > Channels**, confirms the enable switch is on, and checks **Claude Tag version** on the **Advanced** tab. If the channel inherits **Legacy (disabled)**, she sets **New** on the workspace's page.